To tell a client how long a response can be kept before re-fetching, a Model Context Protocol (MCP) server on version 2026-07-28 sends a duration counted in milliseconds. It works much like HTTP `Cache-Control` max-age, and it is a hint: the client MAY cache for that period. Results for `resources/read` (`ReadResourceResult`) and `resources/templates/list` (`ListResourceTemplatesResult`) carry this value, inherited from `CacheableResult`, in the field named `ttlMs`.